The scheduled export contract, Tier 7 of the access ladder in the Claude for Manufacturing plugin's `custom-connector` skill, has a specification as its deliverable. The customer's IT should be able to implement it without a follow-up call. It covers five things:

- Exact fields, with types and units
- File format, encoding and delimiter
- Naming convention and landing path in the M365 folder
- Cadence, and what time window each file covers
- What to do about late or corrected records